Shorter answers are cheaper answers, but the people using a Claude app also receive less text. An optimizer who reports only the lower bill hides that exchange. The honest presentation pairs the cost reduction with how far the median reply length moved, letting the app's owner decide whether the quality tradeoff is acceptable. This applies to any prompt instruction that restricts how long Claude's responses may be, known as a brevity cap.